**Change review: a quarterly tidy-up on self-hosted Claude Managed Agents**

*Proposed change.* Archive an old agent, an unused-looking vault and a batch of sessions, and block one MCP server host.

*Effect on scheduled deployments.* A scheduled deployment starts sessions on a schedule, and these items affect it differently.

- **Agent.** The server archives any scheduled deployment whose agent is archived. Getting that schedule back means creating another scheduled deployment with an active agent.
- **Vault.** A deployment that uses the vault is paused, as it would be for an archived or missing environment. Its creator has to fix the error and unpause it, so confirm that person is available.
- **MCP host.** Blocking the host pauses affected deployments in the same way.

*Effect on sessions.* Archiving removes a session's volume, so owners must copy the `/workspace` files they need beforehand. The server can refuse to archive a session that is `running`; those wait until they leave that state.

*Verification.* After the change, check each scheduled deployment's runs for errors. A state of active isn't proof of health: an active deployment keeps its schedule while every run fails until the reported error is fixed. Where sessions stop starting and the runs show no error, check two causes unrelated to this change. Servers that were busy or down lead to late and skipped runs, and schedules don't run on a server that uses your own authorization service.

*Verdict.* Approved once the deployments that depend on the agent, the vault and the MCP host are listed and their creators notified.